A Specification Enhancement Proposal (SEP) is required for any change to the original deprecation or removal of a Model Context Protocol (MCP) specification feature. Under the MCP Feature Lifecycle and Deprecation policy, such changes include extending the timeline, shortening it through expedited removal, and restoring the feature to the Active state. A restoration SEP supersedes the deprecation SEP, documents the changed circumstances, and follows the same approval path as the deprecation did.